Twenty problems run three times each make 60 runs, yet only 59 are plotted. The missing run had no cost recorded alongside its result and was left out, although it accounted for $10.91 USD of a $432.31 USD bill. Anthropic carried out this separate test on August 3 to 4, 2026, and took its costs from per-request billing records. The plot is the cost-concentration chart for the WideSearch web-research benchmark in Anthropic's cost-optimization guide for Claude Platform.